Claude Academy's "Set up and govern Claude Code" page links five reference guides that bear on governing Claude Code in an organization. Their titles are Security model, Server-managed settings, Zero data retention, Data usage, and Legal and compliance. They appear in the page's reference list together with its deployment and monitoring guides.